**Authenticating a review notices request on Google Cloud**

To fetch Anthropic's compliance review notices from `claude.googleapis.com`, the host for Google Cloud (Anthropic managed), the curl example presents a bearer access token obtained from the gcloud command-line tool. No Anthropic API key appears in that command. The token is generated inline when the beta List Review Notices endpoint is called, by wrapping `gcloud auth application-default print-access-token` in `$( )` inside the header: `-H "Authorization: Bearer $(gcloud auth application-default print-access-token)"`.